`sshConfigs` is a managed setting that pre-configures SSH connections for Claude Desktop. The connections appear in the Code tab's environment selector, the control for choosing where Claude runs. Users can't delete a managed connection, and the only thing they can edit on one is their own **Worktree folder**. Desktop itself reads this key on the local machine.